**CMEK isn't on for our org. Whom do I email?**

*Turns out customer-managed keys were never switched on for our Claude organization. I'm fairly new here and don't know if this goes to our cloud team, our own admins, or someone at Anthropic.*

Send it to your Anthropic account team. They are the ones who turn on customer-managed encryption keys (CMEK) for an organization. Before you write, confirm that the feature really is off. An **Encryption keys** section that's missing from the Claude Console can also mean that **Organization** isn't selected in the dropdown menu at the top of the Data retention page, or that your role doesn't include the section.